**Q: I'm new to this. Do I have to install GitHub's MCP server on every laptop before Claude Desktop can run it locally?**

No separate install is needed. Claude Desktop includes a built-in copy of github-mcp-server. On third-party inference, it runs that copy as a local process when a `managedMcpServers` entry sets `server` to `github`:

```json
{
  "name": "GitHub",
  "server": "github",
  "clientId": "OAUTH_APP_CLIENT_ID"
}
```

The required fields are `name`, a unique display name that users see in connector settings, and `server`. Versions before 20.10192.0 also require `clientId`.

From the device, the server calls github.com, a GitHub Enterprise Cloud tenant on `ghe.com`, or a GitHub Enterprise Server instance. Behind a proxy, its calls go through the proxy that the app resolves for the host serving the GitHub API.